External Storage, the entry you register and activate through the Admin API for a customer-owned bucket, is touched at both ends of an Amazon S3 key change in Enterprise Frontier Safeguards (beta) on Claude Platform. You begin by deleting the existing External Storage. In the middle, you update the IAM roles, the new KMS key's policy and the bucket's default encryption. You finish by registering the bucket again and activating it. This sequence is for IAM roles created with your own tooling.